"How is the product doing?" is the question a product dashboard should settle in a single look. Getting there begins with the decisions the dashboard is meant to support, and the design is worked backwards from those rather than forwards from whatever data exists. Prominence then follows importance: the North Star metric first, the L1 metrics that indicate product health below it, and the detailed L2 metrics used for diagnosis reachable by drilling down. These are dashboard design principles from the metrics-review skill, part of Anthropic's product-management plugin.